Luis drafted an investment memo in Claude using only one company's own financials. His portfolio manager sent it back with a note: the margins look good, but good compared with whom?

Claude's single-company investment memo workflow answers this by combining data sources, which provides both quantitative metrics and competitive context. Daloopa supplies the raw financial data. S&P Global adds competitive positioning through peer comparisons and business relationship mapping.

In practice, Luis retrieves fundamentals such as revenue, operating margins and free cash flow with Daloopa first. He then asks Claude to use S&P Global for competitors' growth and margins, along with the company's major customers and strategic partners. Both integrations need to be enabled, and each provider's data may require its own subscription or API key from that provider.